**Q: Since Managed Agents grants are short-lived anyway, is checking `exp` enough? Feels like replay tracking is overkill.**

It isn't enough. A workload authorization grant from Claude Managed Agents (a signed JWT; beta, by request) expires at most 45 seconds after it's issued, but your authorization server still has to run both the time check and the replay check. For time, the current moment must fall between `nbf` (not before) and `exp` (expiry). For replay, confirm that you haven't already accepted a grant with the same `jti`, the grant's unique ID. If your server also checks `iat`, the signing time, allow a few seconds of clock skew.